**There are two similar key toggles on our Claude Console Security page. What's the difference?**

They differ in reach. Both are on the Security page (`platform.claude.com/settings/security`), where an organization admin can turn off API key creation.

- **Allow creating new API keys** controls the whole organization.
- **Allow creating new API keys in default workspace** controls only keys scoped to the default workspace.

To halt key creation across the organization, switch off the first setting. To block only keys scoped to the default workspace, switch off the second. The narrower setting is useful because the default workspace has no member list, so organization developers and admins can otherwise create personal and workspace keys there.